**How to check whether a job fits Claude Mythos 5.1 before sending it**

Suppose a verified organization wants `claude-mythos-5-1` to read a 400,000-word manual with its diagrams and produce a long rewrite. Four checks settle whether the job fits.

**Check the content types.** Claude Mythos 5.1 takes text and images as input and returns text. It can read the diagrams as images, while its answer will be text only.

**Convert words to tokens with the right ratio.** The context window is 1M tokens. The current tokenizer, introduced with Claude Opus 4.7, packs roughly 555k words (about 2.5M Unicode characters) into that many tokens. The text of the manual therefore comes to about 720k tokens. The ratio from models older than Claude Opus 4.7, about 750k words per 1M tokens, would have suggested only around 533k.

**Size the answer.** On the synchronous Messages API, output stops at 128K tokens. A higher ceiling of 300k tokens exists in beta on the Message Batches API through the `output-300k-2026-03-24` header, for these models:

- Claude Opus 5.5, Opus 5, Opus 4.8, Opus 4.7 and Opus 4.6
- Claude Sonnet 5.5, Sonnet 5 and Sonnet 4.6
- Claude Haiku 5.5

Claude Mythos 5.1 is not among them, and neither are Claude Fable 5.2, Claude Opus 5.6 or Claude Sonnet 5.6. A rewrite longer than 128K tokens should be split into several requests or moved to a listed model in batch.

**Look at the dates in the material.** Both the training data cutoff and the reliable knowledge cutoff of Claude Mythos 5.1 are June 2026. The reliable cutoff marks the date through which the model's knowledge is most extensive and reliable, so put anything more recent into the prompt.